**Would the API warn me if a session's repository never arrived?**

*My script treats any successful session as proof that the agent had the code. For now, the sessions on our self-hosted Claude Managed Agents server are served by a local experimental worker started with `ant beta:worker poll`.*

That assumption fails with this worker. The local experimental `ant beta:worker poll` worker doesn't clone a session's repositories. The session goes ahead without them, and your client receives no error, so a clean run tells you nothing about whether the code was present. Don't use this worker to test repository tasks. For anything beyond a local experiment, start one container for each session and run `ant beta:worker run` in it.